Priya, an account executive selling logistics software, spends the half hour before each customer meeting clicking between her CRM, old notes and a proposal, and still opens the call unsure what she wants out of it. Claude Academy has a use case for this, titled "Call prep." It is a Sales workflow that runs in Claude Cowork and takes about 10 minutes. The result is a prep sheet covering two things: where the deal is and what to ask on this call. To follow it, Priya optionally adds the Sales plugin, connects tools such as Salesforce and Google Drive, points Claude at a folder holding her deal files, and pastes a prompt asking for the prep sheet. Claude writes the finished sheet back to that folder.